**Our legal team has a DPO, a contracts lawyer and someone who does M&A. Which Claude for Legal plugin does each of us need, and what do we run first?**

Each of you gets a different plugin, according to the Claude for Legal QUICKSTART.md. Privacy lawyers and DPOs install `privacy-legal`, and their first command is `/privacy-legal:use-case-triage`. Commercial and contracts lawyers install `commercial-legal` and start with `/commercial-legal:review`. Corporate and M&A lawyers install `corporate-legal` and start with `/corporate-legal:diligence-issue-extraction`.

Run the plugin's setup interview, `/<plugin>:cold-start-interview`, before those commands, since setup has to come before anything else.